**The `gen-test` example skill and its folder layout**

`gen-test` is one of the example custom skills in `skills-reference.md`, a reference file of the claude-automation-recommender skill in the claude-code-setup plugin (GitHub repository anthropics/claude-plugins-official). Its job is to generate tests for a file following project conventions. The skill lives in `.claude/skills/gen-test/` and bundles two sample tests, which its SKILL.md links to as the expected patterns:

```
.claude/skills/gen-test/
├── SKILL.md
└── examples/
    ├── unit-test.ts
    └── integration-test.ts
```

Its frontmatter sets `disable-model-invocation: true`, a setting that lets the user invoke the skill but stops Claude from invoking it.